Google Ads by Markifact, a plugin for creating, managing and reporting on Google Ads in Claude, carries the Verified developer tier in the Claude marketplace. The marketplace defines this tier in terms of who built the plugin: Verified plugins come from developers whose identity Anthropic has verified. In this case the developer is Markifact.